A data scientist charting tool calls around the end of May 2026 sees the line climb in steps over five days. He is about to credit the jump to a company newsletter.

Staggered start dates could explain the steps. Read/write call classification in the beta Get Connector Usage endpoint (`GET /v1/organizations/analytics/connectors`) sorts tool calls into `read_call_count`, `write_call_count` and `unclassified_call_count`, and it is forward-only for each surface:

- Claude in Office from 2026-05-29
- Claude Code from 2026-05-30
- claude.ai from 2026-06-01
- Cowork from 2026-06-02

A trend that includes all four surfaces should therefore begin on 2026-06-02. One more effect concerns Cowork: calls from Cowork clients that predate forwarding of the read-only annotation land in `unclassified_call_count`, not in the read or write bucket. The endpoint is for organizations on a Claude Enterprise plan and takes an API key with the `read:analytics` scope.